A developer who runs a community forum notices small things: a second way to log in that nobody uses, three URLs that reveal usernames, a debugging page, and a footer printing the software version. None looks like a bug, and he wonders whether they matter.

Each matches a candidate pattern in the Claude Security plugin's Default Attack Surface Reduction stage, which looks for default-reachable code that default functionality does not use:

- **Redundant authentication channels**: alternate login or credential mechanisms that default functionality never exercises.
- **Enumeration paths**, especially several routes to the same identity or metadata.
- **Administrative and diagnostic conveniences** reachable by default, such as debug endpoints and in-application file editors.
- **Fingerprinting emitters**: version strings and metadata the application volunteers.

The stage tells Claude to check for all four when finding candidates.